Ravi's research dashboard, written with the Python Agent SDK, lists files returned by an external MCP (Model Context Protocol) server. He has two bug reports. A search that matched 80 files displayed only 50, and some tool results crash the page with a `KeyError`.

Both come from how the Claude Code CLI fills the `resourceLinks` key in `UserMessage.tool_use_result`, the list of file links from a tool result. The CLI keeps at most 50 links per result. It also stops adding links once the list reaches 64 KiB of serialized JSON, so the list can end before 50.

The crash happens because the CLI omits the key entirely when a result has no links and on results from subagents. A lookup with a default avoids it:

```python
links = (message.tool_use_result or {}).get("resourceLinks", [])
```

The key requires Python Agent SDK 0.2.150 or later and Claude Code v2.1.257 or later.